**Which headers does the agent versions listing accept?**

*New to the Claude API here. I'm building the request for `GET /v1/agents/{agent_id}/versions` by hand and want to know what Anthropic-specific headers I can set.*

List Agent Versions, a beta Managed Agents endpoint, defines three headers, and each is marked optional:

- `anthropic-version`, a string
- `anthropic-beta`, an array of AnthropicBeta values
- `anthropic-workspace-id`, a string

In the documented curl examples, `anthropic-version` is `2026-10-21` and `anthropic-beta` is `managed-agents-2026-04-01`. The `anthropic-workspace-id` header shows up in the Claude Platform on AWS example. Those examples also carry credentials, such as `Authorization: Bearer $ANTHROPIC_API_KEY` for a request sent to `api.anthropic.com`.